**`description`, `version`, `license`, and `name` from skill frontmatter**

Four frontmatter fields of a top-level `SKILL.md` reach the plugin manifest in a Claude Enterprise Plugins API upload, provided that frontmatter declares plugin components under a manifest key like `commands`:

| Frontmatter field | Manifest result |
| --- | --- |
| `name` | `displayName`, cut to the first 64 characters |
| `description` | `description`, cut to the first 500 characters |
| `version` | merged |
| `license` | merged |

A value set in `plugin.json` is kept over the frontmatter's.